**Q: My understanding is that eval-audit-and-sweep has two parts and I can ask for just one of them. Is that correct?**

Yes. The eval-audit-and-sweep skill in anthropics/cwc-workshops is a two-phase playbook for getting trustworthy cost-quality numbers out of an existing LLM eval. Phase 1 audits the eval for common reliability issues. Phase 2 wraps the eval in a model/parameter sweep, running it across models and inference settings, and produces a recommendation. The skill states that the phases are independent, so you may ask Claude for only the audit, only the sweep, or both. If you ask for both, the skill has Claude do the audit first.